**The Message Batches list endpoint**

The list endpoint of the Claude Message Batches API returns all the Message Batches in your Workspace. Its results are paginated, meaning they arrive in pages rather than as one response. In the Python SDK the method is `client.messages.batches.list`, and iterating over its return value makes the SDK fetch additional pages as they are needed.

```python
import anthropic

client = anthropic.Anthropic()

# Automatically fetches more pages as needed.
for message_batch in client.messages.batches.list(limit=20):
    print(message_batch)
```